**Do the JSON schemas and tool outputs I pass to Claude count as billable tokens, or just the chat text?**

They count. Tool use in the Claude API adds tokens from three places:

- The `tools` parameter, which carries each tool's name, description and schema.
- `tool_use` content blocks, which appear in both API responses and API requests.
- `tool_result` content blocks, which appear in the requests you send.

A verbose description or a large schema therefore raises your input tokens, and so does a bulky result that you pass back in a `tool_result` block. Separately from these three, any request that uses `tools` also gets an automatic tool use system prompt, whose token count depends on the model.